Registering all of a GitHub owner's repositories as plugin marketplaces with one wildcard doesn't work in Claude Code. Pass `owner/*` to `claude plugin marketplace add` and the command refuses it, because it isn't a valid `owner/repo` shorthand. Write it in the `extraKnownMarketplaces` setting and Claude Code takes the value literally, so cloning fails. Both routes need a single repository, such as `acme-corp/plugins`, as the `repo` value of the `github` marketplace source.